A sandboxed command that has to talk to GitHub gets four allowlist entries: the bare `github.com`, the wildcard `*.github.com`, plus `lfs.github.com` and `api.github.com`. Alongside them, `filesystem.allowWrite` is set to `["."]` so the command can write in its working directory. The README of Anthropic Sandbox Runtime (srt) gives this configuration as its recipe for GitHub access with all necessary endpoints.

```json
{
  "network": {
    "allowedDomains": [
      "github.com",
      "*.github.com",
      "lfs.github.com",
      "api.github.com"
    ],
    "deniedDomains": []
  },
  "filesystem": {
    "denyRead": [],
    "allowWrite": ["."],
    "denyWrite": []
  }
}
```